**Customers have been happy with our current model's replies for months. Isn't that log the fairest answer key for judging the Claude model we might switch to?**

No. A migration is where model-derived gold answers (the references that outputs are scored against) do the most damage. Gold derived from the incumbent, the model you run today, makes the incumbent look best by construction, because the scoring rewards resemblance to its own outputs. The successor is penalised for every stylistic difference, even where its answer is right.

The rule is firm: never use model A's outputs as gold when the question is A vs B. Your question is exactly that, with the current model as A and the candidate Claude model as B, so its logged replies can't be the answer key for this comparison.